**A login server that won't register clients automatically**

The identity team at a property-management vendor creates each OAuth client by hand and offers no automatic registration. Kofi, who is building the vendor's remote MCP server so that landlords can use it as a connector in Claude, needs Claude to sign people in with a client that his team has already created.

The `oauth_anthropic_creds` authentication type fits. It is OAuth 2.0 with Anthropic-held client credentials: Anthropic holds the credentials of the client, and each landlord signs in with their own account when they connect. The type is supported, and Kofi sets it up by entering the client in the developer portal.

The URL option of his listing matters. `oauth_anthropic_creds` works with a Universal URL and with Multiple URLs, but it doesn't work with a URL pattern, where each user enters their own server URL.